**Q: My sub-agent acts as if it never heard what the user said earlier. I thought sub-agents shared the chat with the main agent. Is something broken?**

Nothing is broken. In the Claude Agent SDK (Python), a sub-agent has its own isolated context window and does not see the conversation history. All it receives is the prompt the main agent passes in the `Task` tool call:

```
Task(subagent_type="...", prompt="...")
```

The main agent does see the conversation history, so any earlier detail the sub-agent needs has to be included in that `prompt`. Sub-agents are the main agent's workers: each is spun up on demand, runs to completion, returns one answer and is then discarded.